# Worked example: adding tool inputs to Cowork monitoring events

A platform team on an Enterprise plan already exports Cowork events to its OpenTelemetry collector and now wants to see the arguments that tools are called with. (Monitoring also works on Team plans.) Tool inputs count as content, like user prompt text and model response text, which events can carry in addition to metadata.

Two settings choose content. The first is the set of **Content capture** checkboxes, set once for the organization. The second is `otlpContentCapture`, a managed configuration key, or device policy, deployed to each user's device. Its category for tool inputs is `toolDetails`.

The team first considers deploying only the key. Cowork sessions on a device with the key would follow it, and cloud sessions started from Claude Desktop on that device could follow it too. Chats in the unified Claude experience would not, because they follow the checkboxes.

Since its settings show the checkboxes, which not every organization has yet, an Owner opens **Organization settings > Data and privacy**, opens the Cowork item under **Monitoring** (named, for example, **Cowork and Cowork in the cloud**), selects **Tool inputs**, and saves. To check the result, the Owner starts a fresh Cowork session, since settings load at session start and running sessions can keep the old configuration.

An engineer notices `workspace.host_paths` in the events and asks whether the new selection added it. The selection is not the cause. That field is metadata, as is `user.email` on first-party deployments, and neither the checkboxes nor the key controls either one.